**A leftover field that causes a 400 error**

Changing only the `type` in a shared thinking configuration can make a Claude Messages API call fail. This request returns a 400 error:

```json
"thinking": {"type": "disabled", "display": "omitted"}
```

The culprit is `display`, the field that chooses the text in thinking blocks, which is rejected next to `"disabled"` and next to `"between_tools"`. Those two types take no other fields. Only `"adaptive"` and `"enabled"` accept `display`, and the same holds for `block_binding`, a preserved thinking field available with the `thinking-binding-controls-2026-08-01` beta.